The `ai-tool-handoff` skill in the corporate-legal plugin of Anthropic's claude-for-legal repository tells Claude to end with the next-steps decision tree defined under `## Outputs` in CLAUDE.md. Claude is instructed to customize the options to what the skill just produced. Five default branches exist: draft the X, escalate, get more facts, watch and wait, and something else. The skill calls them "a starting point, not a lock-in", and the lawyer is the one who picks among the options.